Getting data from a loan file into the bank's system takes two automated steps at MVB Bank, each with a human check. The entry step belongs to a robotic process automation (RPA) worker, whose output a person reviews. Before that comes the reading step, where a person checks any result under the confidence threshold. The reader is MVB's Claude-based document-reading digital worker, which, per Anthropic's case study, handles any digital format and locates the needed information even under different labels.